The bookkeeper for a staking operator knows the ledger is crowded with near-identical entries but cannot say which wallets or tokens cause most of them. Finding that out is the job of Step 2, Discovery, in the tres-rollup-rules skill of the TRES Finance plugin for Claude Code. The skill calls it the core analysis. A rollup rule consolidates repetitive sub-transactions into a single entry per day or month, and the skill finds candidates from the data. Claude first runs aggregation queries to see which (wallet, asset, direction) groups have the most repetitive volume, where direction means inflow or outflow. It then drills into discriminating filters, the optional conditions such as method IDs or sub-transaction type that narrow what a rule claims. The bookkeeper gets candidates drawn from actual counts.